**After we changed a setting, a Compliance API security posture control went to `failed`, though its attestation is still listed. Shouldn't the attestation keep it passing?**

Being listed is not the same as being in effect. On an automatic control, an attestation does not apply while the value the check reads differs from the value it was saved on. During any period when an attestation is not in effect, `status` and `rating` are what they would be with no attestation at all.

Visibility follows the attestation's kind. A kind the response normally shows, such as an accepted risk on a failing automatic check, still appears, with a `state` other than `in_force` or `null`. A kind the response leaves out, such as Failed, stays `null`. Check `state` on your control; `setting_changed` would match what you describe.